**Q: My MCP server calls `ui/open-link`, and I'd like users not to get a confirmation prompt every time it opens my site. Can I arrange that in my directory submission?**

Yes. Declare allowed link URIs when you submit the connector to Anthropic's directory. Doing so is recommended for any server that calls `ui/open-link`.

What happens depends on the kind of link:

- Declared HTTPS origins open without a confirmation prompt.
- Declared custom URI schemes also open without a prompt, but only outside Claude Desktop.
- Other web links still prompt the user.

For your own site, declare its HTTPS origin. If you rely on a custom URI scheme, don't count on prompt-free opening in Claude Desktop.